**Q: Nothing is arriving in the S3 bucket we built for Enterprise Frontier Safeguards on Amazon Bedrock. Which bucket settings are known to break delivery?**

Two settings make deliveries fail, so look for them first:

* An Object Lock default retention on the bucket
* A bucket policy that denies uploads without an encryption header

Enterprise Frontier Safeguards (EFS) keeps retained prompts and responses in storage that the customer controls, which on Bedrock is an S3 bucket with a KMS key. AWS accepts a bucket that has either of these settings, so acceptance doesn't rule them out as the cause. Neither should be set on an EFS bucket, whether your platform holds it or the end customer (the customer to whom you serve Claude) does.